A volunteer at an animal shelter has a messy CSV file of adoption records and needs numbers that she can check. Anthropic's October 2024 announcement of the analysis tool, which let Claude write and run JavaScript in Claude.ai, described this kind of task. When a user needed precise, verifiable answers from data such as CSV files, Anthropic said, Claude worked "more like a real data analyst." It did not have to rely on abstract analysis alone. According to Anthropic, Claude could process the data systematically, cleaning it, exploring it and analyzing it step by step until it reached the correct result. The volunteer's file would go through those stages. An update of November 5, 2025 said that code execution was replacing the tool.